**The MCP Filesystem Server and its tools**

The Filesystem Server is a local Model Context Protocol (MCP) server that gives Claude Desktop tools for working with files. Its tools cover four kinds of work:

- reading file contents and directory structures
- creating new files and directories
- moving and renaming files
- searching for files by name or content

No action executes until the user explicitly approves it, so the user keeps control over what Claude can access and modify.